**Looking up effective spend limits from TypeScript**

To find an organization's effective spend limits, a program sends a GET request to /v1/organizations/spend_limits/effective. With the Anthropic TypeScript SDK, the result comes back typed as a `SpendSummariesPageCursor`. The call that produces it is `list` on the `effective` sub-resource of `client.organization.spendLimits`, and request parameters are passed to it as one object.

```ts
// GET /v1/organizations/spend_limits/effective
client.organization.spendLimits.effective.list({ ...params })
```